A marketing coordinator at an events company has inherited a contact list that is two years old. Many entries are thin or out of date, and his director has asked him to note what each candidate tool says about the data it supplies.

For Vibe Prospecting, a plugin in the Claude marketplace, the answer comes from its own listing: "Vibe Prospecting provides fresh and compliant B2B data through a complete enrichment hub." B2B means business-to-business, and enrichment means adding details to what is known about a company or a person.

The words "fresh," "compliant" and "complete" are the listing's own description of the product, so he records them as Vibe Prospecting's claim. He can also note which data the listing says a search reaches, including emails, phone numbers, roles, growth signals, tech stack details, business events and website changes.